To cut costs on repeated input, the developer of a podcast show-notes generator padded a 600-token instruction block with extra examples until it passed 1,024 tokens. That was the minimum cacheable prompt length on Claude Opus 4.8: anything shorter couldn't create a prompt cache entry.

On Claude Fable 5.2 the padding serves no purpose. Prompt caching on `claude-fable-5-2` has a minimum of 512 tokens, half the Claude Opus 4.8 figure. The original 600-token block clears it, so the developer can delete the filler examples.

The lower minimum also affects prompts nobody padded. Any prompt that was too short to cache on Claude Opus 4.8 but has 512 tokens or more can create cache entries on Claude Fable 5.2, with no code changes. While migrating, the developer should review prompts whose length is near the minimum. One shorter than 512 tokens still falls below it.